You.com became the first to integrate large language models (LLMs) into a search context in 2021, according to Anthropic's customer story on the company. The integration started with one use: code generation for developer queries. You.com later grew from its search engine origins into what the story calls a productivity engine, using LLMs that include Claude for research, problem solving and workflow automation.